**What `sessions.create()` leaves undone in Claude Managed Agents**

`sessions.create()` in Claude Managed Agents creates a session, meaning one run of an agent, and resolves that session's resources, such as mounts. The call does not itself provision the sandbox, the container in which the agent's tools execute. Resolving resources and provisioning the sandbox are separate things, and creating the session covers only the first of them.